Trap 7 of the QuickBooks report traps file in Anthropic's Small Business plugin tells skills to read both `qbo_payroll_get_company_payroll_readiness` and `qbo_payroll_get_employees`. The roster comes from the employee list, since that call returned rows. A payroll run is never staged while readiness says not ready, whatever the list shows. Skills give the owner both answers in one line so that the contradiction is on record, and they raise it with the connector rather than work around it.